**What can interrupt service when an MCP tunnel leaves the research preview**

Anyone who schedules an MCP tunnel migration in Claude Enterprise needs to know which events reach the people and clients that depend on the tunnel. Four are worth planning for.

| Situation | Effect | Response |
| --- | --- | --- |
| A tunnel marked "This is a beta tunnel" is replaced | Each connector gets a new URL | Members connect again |
| That tunnel is still waiting for replacement | Its server certificate expires after 90 days | Check that renewal runs |
| A `3.0.0-alpha` release is upgraded | Long calls can be cut | Get the steps from the account team |
| A Beta token is rotated on release 3.0.0 or later | Tunnel clients that use it are disconnected | Do not rotate it for an upgrade |

Replacement asks the most of members, because the new tunnel comes with a new domain. An Owner adds every connector that setup did not already add, and the old connectors remain while members move. Once they have connected, the Owner removes each custom connector aimed at the old domain in **Organization settings > Connectors**.

The certificate matters during the wait itself. Renewal has to be confirmed on Helm and on Docker Compose alike.

The alpha upgrade differs from replacement in that the tunnel holds on to its ID, its domain and its connectors. Alpha releases use other values and image names, which is why the Anthropic account team is contacted before a token is created or the upgrade begins.

The last row is avoidable. An upgrade on release 3.0.0 or later does not call for a new Beta token.